**Worked example: a federation rule and its workspaces**

An administrator wants to create a federation rule in the Claude API, attach a workspace to it, and later take that workspace off again. Federation rules belong to the endpoints that manage workload identity federation (WIF). Each request below needs an OAuth access token with the `org:admin` scope, so the administrator has one ready and does not use an Admin API key, which these endpoints do not accept.

She starts by seeing which rules exist, then creates a new one. Both calls share a path.

```
GET /v1/organizations/federation_rules
POST /v1/organizations/federation_rules
```

To inspect the new rule, she puts its identifier in the path and uses GET. When she needs to change the rule, she sends POST to that identical path.

```
GET /v1/organizations/federation_rules/{federation_rule_id}
POST /v1/organizations/federation_rules/{federation_rule_id}
```

Next she adds a workspace to the rule and lists the rule's workspaces to check the result.

```
POST /v1/organizations/federation_rules/{federation_rule_id}/workspaces
GET /v1/organizations/federation_rules/{federation_rule_id}/workspaces
```

Some time later, the workspace should no longer be attached. Removal names both the rule and the workspace.

```
DELETE /v1/organizations/federation_rules/{federation_rule_id}/workspaces/{workspace_id}
```

That last request is the one place among the Federation endpoints where the DELETE method appears. The other six calls in the example used GET to read and POST to create, update or add.